**The same session, a later timestamp on the second read**

Reading `GET /v1/compliance/apps/sessions/local` months apart can show one Claude Enterprise session from a user's machine with two different apparent start times. Older calls expired in between, and the timestamp moved up to the earliest call that remains. A session that was running when capture started likewise shows its first captured call, not its true beginning. Match records across walks by `id`, without parsing it, since the format might change without notice. The shifting Compliance API field is `created_at`, expressed in UTC.